# Memo to account managers: when to ask a customer to link again

Our app uses Linked billing, part of the Claude Platform OAuth beta. A linked customer with their own access token depends on our back end renewing it at `auth.claude.com` with a refresh token. A failed renewal doesn't always mean that the customer has to act.

**Ask for a new link when engineering confirms one of these:**

- The refresh got `invalid_grant` because the refresh token expired or was already used, the connection ended, or its workspace was archived.
- The refresh hit a read timeout. It might still have been running, so the token isn't sent again.
- An answer was lost, and the single immediate retry didn't return new tokens or couldn't go out in time. If that retry did return tokens, we store and use only those, and the customer does nothing.

**Hold off when the cause of `invalid_grant` is still unknown.** The response doesn't state a reason. Refreshes for that customer stop while two possibilities are checked. The customer's organization may be suspended, which Anthropic support or our Anthropic account team can confirm. In that case we don't unlink, and we keep the refresh token because it works again once the suspension ends. If every customer failed at the same moment, the cause may be ours, such as an archived workspace.

**Leave `unauthorized_client` to engineering.** Its `error_description` usually names the problem, for example a missing default workspace or `offline_access` removed from the app. We fix it and resend. The exception is a changed or archived operator service account: every refresh of a working token then gets this error, and resending can't help.

**One customer type is different.** Someone who approved only the deprecated scope has no access token of their own.